**Opus 4.8 rate card, please. Every line, including caching and batch.**

Claude Opus 4.8 prices, per million tokens (MTok):

| Item | Price |
| :-- | :-- |
| Input | $5 |
| Output | $25 |
| 5-minute cache write | $6.25 |
| 1-hour cache write | $10 |
| Cache read | $0.50 |

The Batch API takes 50% off both input and output, which makes them $2.50 and $12.50 per MTok on Claude Opus 4.8. Writing to the prompt cache costs more than plain input, and the 1-hour write is double the input price. The $0.50 cache read is 10% of this model's base input price. That percentage differs by model, so don't carry it over to other Claude models without checking.